An operations director, Adaeze, is about to ask Claude to "catch me up" and wonders how to get a summary arranged around what she acts on first. In Cowork, the Claude workspace connected to her tools, a daily briefing prompt should describe the structure she wants and what counts as urgent. She names the sources and then the sections:

```
I need my morning briefing. Pull from Slack and Notion, and visit my team dashboard: https://metrics.acme-corp.com/ops-team
Structure it as:
- Urgent items from the dashboard (anything red or trending down)
- Slack threads where I'm mentioned — read the full threads for context
- Threads I'm not in but should probably know about based on my current tasks
- Tasks due this week and anything blocking them
```

Here "red or trending down" defines urgency, and the four bullets define the layout. She can also ask for deeper context on urgent items: who is involved, what has been discussed and what is unresolved.